**The `canned-responses`, `legal-risk-assessment` and `meeting-briefing` skills**

`canned-responses`, `legal-risk-assessment` and `meeting-briefing` are skills in Anthropic's Legal Productivity Plugin for in-house legal teams. The first, `canned-responses`, covers template management, response categories and escalation triggers. The second, `legal-risk-assessment`, supplies a risk severity framework, classification levels and escalation criteria. The third, `meeting-briefing`, covers a methodology for meeting prep, the gathering of context and the tracking of action items.